**Q: Some of my cells only have ATAC data and others only have RNA. Can MultiVI estimate the half that's missing, and which calls do that?**

It can, and each direction has its own method on the trained model. In the scvi-tools skill of Anthropic's bio-research plugin, the MultiVI reference calls `model.get_normalized_expression(modality="rna")` to impute RNA expression for ATAC-only cells, and notes that this is useful when integrating with ATAC-only datasets. For the opposite case, `model.get_accessibility_estimates()` imputes accessibility for RNA-only cells, and the reference calls it with no arguments.

```python
# RNA expression for ATAC-only cells
imputed_rna = model.get_normalized_expression(
    modality="rna"
)

# Accessibility for RNA-only cells
imputed_atac = model.get_accessibility_estimates()
```